Before leaving on Friday, Amara, a mobile developer, scheduled Claude Tag to do a single piece of code work in her team's GitHub repository on Saturday. By Monday nothing had happened. She assumed the job would try again by itself and considered waiting another day.

Waiting won't help. In Claude Tag, a one-time scheduled job that can't reach its GitHub repository is disabled as soon as the first attempt fails. Recurring jobs behave differently: they skip the failed run, retry on their next schedule, and disable themselves only after three consecutive failures spanning at least an hour. To learn what went wrong, Amara should open the page of the routine, which is Claude Tag's name for a scheduled job. That page shows why the one-time job was disabled.